AIKKA is a smartphone voice survey tool that Pacific Community Ventures (PCV), a community lender, built more than three years before its Claude case study. Clients who opt in answer open-ended questions by speaking in their native language, for up to five minutes at a time. An engine transcribes every response. Claude, which PCV runs as Claude Opus through the API, then tags each transcript for sentiment, emotion and theme, and the tags feed a dashboard that updates as answers arrive.